**End-to-end checks of the Browser Use Demo**

Performance with 1000+ messages is one of seven areas that the Browser Use Demo test suite, in Anthropic's claude-quickstarts repository, examines end to end. The other six are deeply nested content, the full user interaction workflow, the way errors propagate across components, event loop management with async operations, the initialization and persistence of state, and the complete message rendering pipeline. All seven belong to the file `test_integration.py`.